Converting, resizing, watermarking and tagging images through a command-line interface (CLI) is the job of one part of the Contenta Converter plugin, which is listed in the Claude marketplace. The tool that carries out the work is the Contenta Converter CLI, and its command is `contenta`. The part of the plugin that handles these four tasks with that CLI is named contenta-image-processing.